**Q: Do I have to pick the book of record every session, or can Claude remember it?**

Claude can't save it, but you can. After you name the book of record, the alts-brief skill in Anthropic's Claude for Financial Advisors plugin tells Claude to open its reply, before its first read to that platform, by offering text for you to paste into **Settings → General → Instructions for Claude**:

```
For the [household] household, treat [system] as the book of record for the liquid book and IPS target. Don't ask me to choose again for this household.
```

Because Claude can't write those settings, the skill instructs it never to offer to save the choice itself or to say it has. The offer comes first even when your answer also supplies a different name to search.